Token storage in "Building a SaaS App with Zoom OAuth Integration", a guide from the partner-built Zoom plugin in Anthropic's knowledge-work-plugins repository, happens after the OAuth callback. The app exchanges the authorization code for an `access_token` and a `refresh_token`, encrypts both, and writes them to the user's database record. It also sets `token_expiry` to `Date.now() + 3600000`, which is one hour later.

```javascript
const { access_token, refresh_token } = await exchangeCode(code);

await db.users.update({
  zoom_access_token: encrypt(access_token),
  zoom_refresh_token: encrypt(refresh_token),
  token_expiry: Date.now() + 3600000
}, { where: { id: userId } });
```